**Q: How do I start the host side of the claude-quickstarts Daytona demo? I figure `standardwebhooks` has to be installed in every sandbox as well.**

It doesn't. The `standardwebhooks` package backs `client.beta.webhooks.unwrap()`, which verifies incoming webhooks, and only the host running the orchestrator needs it. In the anthropics/claude-quickstarts Daytona demo, that orchestrator is the FastAPI app `daytona_webhook.py`. Install its dependencies, export five variables and launch it:

```sh
cd daytona
pip install fastapi uvicorn daytona-sdk standardwebhooks 'anthropic>=2.0.0,<3'

export DAYTONA_API_KEY=... DAYTONA_API_URL=...
export ANTHROPIC_ENVIRONMENT_ID=env_... ANTHROPIC_ENVIRONMENT_KEY=sk-ant-oat...
export ANTHROPIC_WEBHOOK_SECRET=placeholder    # until you register the webhook

uvicorn daytona_webhook:app --host 0.0.0.0 --port 8080
```

The app listens on port 8080. The webhook secret remains a placeholder until the webhook is registered in the Console.